# How to check a plugin and its MCP servers with Claude Code 2.1.281

Claude Code 2.1.281 gave plugin authors more feedback about hooks and MCP (Model Context Protocol) servers. These steps use it.

**1. Run the validator.**

```bash
claude plugin validate
```

As of 2.1.281 the command includes MCP server checks. It reports three kinds of problem: `.mcp.json` entries that would be silently dropped at load, `${user_config.*}` references that are undeclared, and insecure URLs.

**2. Quote the plugin root in shell-form hooks.** The validator now warns when a shell-form hook leaves `${CLAUDE_PLUGIN_ROOT}` unquoted. Put quotes around the variable, because the unquoted form breaks when the plugin's path contains spaces.

**3. Read hook failures by name.** If a plugin hook fails, the error message names the offending plugin, so you can tell whether yours is responsible.

**4. Consider a browser-based flow.** The release added MCP URL-mode elicitation, which lets a server ask Claude Code to open a flow in the browser. It is available on 2026-07-28 protocol connections. When the server has no way to confirm that the flow was completed, Claude Code leaves no waiting dialog on screen.

**5. Interpret skill names correctly.** The `/plugin` Installed list, along with the `/` menu, `/skills` and `/context`, shows a skill synced from claude.ai by its short name rather than as `anthropic-skills:<name>`. The short name is used only when no other command uses it.